**Which Zoom iOS Meeting SDK version was the Zoom plugin's iOS reference material based on?**

The iOS versioning and compatibility reference in the Zoom plugin's Meeting SDK skill records the observed local SDK package as `v6.7.5.33005`. The Zoom plugin is a partner-built Claude plugin for planning, building and debugging Zoom integrations, and it is kept in Anthropic's knowledge-work-plugins repository on GitHub.

For documentation, the reference gives no version number. Its baseline is the iOS Meeting SDK docs tree as it stood when the docs were crawled. Read both as a record of what was observed at that time: `v6.7.5.33005` is the package that was on hand locally, and the docs baseline is the tree that was current during that crawl.